**Attribution line: the unit of work when edits overlap**

An attribution line is one line of output from `prefix_diff.py`, the script that compares a pair of Claude API requests in a preserved-thinking migration. Each line stands for one edit to already-sent history and one site in the code. On models such as Claude Fable 5.2, these edits invalidate later `thinking` blocks. When several edits hit the same request, which is the usual case in a harness that grew over time, the work is divided by attribution line and not by break pattern. The lines are ranked, and each is fixed as its own diff.